**Plugin installs that stay pending on older Claude Code versions**

An IT administrator supports two developers who installed the same plugin from the `/plugin` panel. For one of them, Claude Code reloaded plugins by itself after the install. The other saw `Run /reload-plugins to apply.`, carried on working, and later complained that the plugin never started.

A version difference can explain this. Before Claude Code v2.1.268, an install that didn't activate during the install stayed pending until the user ran the reload command manually. From v2.1.268 on, the panel closes and Claude Code runs the reload itself, or queues it until the streaming response finishes.

Anyone on a version earlier than v2.1.268 needs to type this at the Claude Code prompt:

```text
/reload-plugins
```

Output that begins with `Reloaded:` and lists counts of plugins, skills, agents, hooks, and servers confirms that the plugin is active.